**Updates still blocked after an admin allows them**

On Claude Desktop 7.37095.0 and later, a device can keep refusing updates for a while after an admin lifts the restriction in the Enterprise Admin Console. The app remembers the earlier block across launches. It has to fetch, during a launch, a configuration where the restriction is off, and updates then become unblocked either at that launch or at the following one. A user who signs out clears the block as well. The restriction in question is the console's **Block auto-updates** switch.